**How many inputs does a first eval for a Claude app need?**

An eval for a Claude-powered application has three parts: a set of input examples, a way to run the app on each one, and a way to grade each output. The first sizing question concerns the inputs, and the working range for a first eval is about fifteen to a hundred.

The lower bound is statistical. Below fifteen cases, each one carries so much weight that a single flaky case, one that passes on some runs and fails on others, moves the score noticeably. In a ten-case pass/fail set, one flip shifts the result by ten points without any change to the app.

The upper bound is human. The person who owns the app has to read the proposed inputs and confirm that they resemble real traffic, that nothing obvious is absent, and that nothing irrelevant is included. That approval is the reason the owner later believes the score. An eval that skips it may run perfectly and still be ignored when decisions are made. Once a set goes well past a hundred cases, the owner will not actually get through all of them, and the approval loses its purpose.

Large sets remain usable with a different review method. A person reads a stratified sample, meaning a selection drawn from each group of cases, and programmatic checks cover the remainder.

The first size is not permanent. A team can begin with a set inside the range, get it approved, and add cases afterwards.